**Q: My Managed Agents session uses async tools and has said `running` for ages, though the agent seems to be doing nothing but waiting. Is it harmless to interrupt it so I can tweak the tool list?**

It has a cost. In Claude Managed Agents (beta, header `managed-agents-2026-04-01`), a session with async tools can remain `running` while the agent does nothing except wait. That status is normal in your situation.

Updating the agent requires an `idle` session, and a `user.interrupt` event is how you get a running session there. However, the interrupt ends the work that the agent is waiting for. If you need that pending work, hold off on the tool change. Interrupt only when you're willing to lose it.